An invoice-processing agent created some time ago has stopped starting new jobs: every new session comes back with a 400, and an attempt to tweak the agent is not accepted either. Its stored definition in Claude Managed Agents includes a custom tool (one that the application executes) named `ant__lookup_vendor`.

Custom tool names can't start with `ant__`, and the rule affects agents that already store such a tool. A new session that would run with it is refused with a 400. The agent itself accepts only an update that sends `tools` without the offending tool. The way out is an update whose `tools` array omits `ant__lookup_vendor`, with the tool declared under an allowed name such as `lookup_vendor`. Since updates replace `tools`, the developer resends the other tools too, including each custom tool's `permission_policy`, which otherwise resets to the default.